An observatory's data portal shows a status light while an agent sorts a season of telescope logs. The light stays on "busy" during stretches when no agent appears to be doing anything, and the developer suspects a bug.

This is expected behavior in Claude Managed Agents (beta). The job is a workflow run, a program the agent wrote that the server executes in the background, with each of its agents in a separate session thread. For as long as that run is running, expect the session to report `running`, including moments when none of its threads is working.

The light has a second state worth showing. The session turns `idle` with stop reason `requires_action` when no thread is working and a thread is waiting on your client, for example on a tool call. Label that state "needs input" rather than "finished".